During thesis season, a political science master's student relies on Claude for long working days. She wants the strongest models available, enough messages to last through a day of revisions, and dependable access at busy times. She is unsure whether an individual plan or her university's offering would serve her better.

Her university sponsors Claude for Education, and that account covers all three needs. It includes access to the newest, most advanced Claude models. Its usage limits are higher, with more messages per day than individual plans provide. It also gives priority access during high-traffic periods.

She can use it by signing in at claude.ai with her university email. Her university may have customized certain features or applied specific policies, so its IT department is the place to confirm what her Claude for Education account includes.